Pull frequency is the pitfall of pull-based Claude ticket routing, the design in which your code fetches the latest support tickets on a schedule and routes them at pull time. Problems can appear at both extremes. A frequency that is too high might make unnecessary calls to the support ticket system. A frequency that is too low might make routing overly slow.